A Verified developer tier in the Claude marketplace means that a plugin comes from a developer whose identity Anthropic has verified. One plugin with that tier is a set of twelve Meta advertising skills made by Automations.app and filed under the Marketing and APIs categories. Its title is Meta Ads Skills - Automations.app.